While debugging, Ivan decoded a token at his gateway and found fields he didn't recognize. He considered two changes: rejecting tokens with unknown fields, or using one of them to route requests.

Both would be mistakes. Claude Tag's identity tokens, sent through Federated agent access, may carry extra claims that Anthropic uses internally for audit, and Anthropic may add claims later. The documented claims are `iss`, `sub`, `aud`, `iat`, `nbf`, `exp`, `jti`, `tenant`, `agent_id`, `profile_id`, `platform`, `slack_workspace_id` and `slack_channel_id`.

For any other claim, a verifier must ignore it, never base an authorization decision on it, and never depend on it being present. Ivan sets his parser to tolerate unknown fields and keeps his access decision on `sub`, the subject that names his organization and agent.